**Apply again** is the button to click in Anthropic's Verification Portal when an Enterprise Frontier Safeguards (EFS, in beta) application shows **Not eligible yet** and the page says when the company can reapply. That status means the application wasn't approved or the approval ended. The company waits until the stated time before clicking. When the page gives no time for reapplying, the company clicks **Contact support** instead.